**What does Claude's prompt cache physically hold, and for how long?**

Claude API prompt caching holds two things: KV (key-value) cache representations of the cached content, and cryptographic hashes of that content. Both live in memory only, and neither is stored at rest.

How long they last depends on the lifetime you use. A standard entry has a minimum lifetime of 5 minutes, and an extended entry has a minimum lifetime of 1 hour. Those figures are floors rather than exact deletion times. Once the lifetime has passed, the entry is deleted promptly, though not immediately, so removal doesn't necessarily happen at the very moment the 5 minutes or the hour run out.